**Q: I was told Claude for Work data is never used for training, full stop. So clicking thumbs down on a bad answer is just a private rating, right?**

That belief is missing an exception. Anthropic's default for commercial products such as Claude for Work, the Anthropic API and Claude Gov is not to train its models on inputs or outputs, but you can step outside that default.

When you explicitly report feedback or bugs to Anthropic, Anthropic may use your chats and coding sessions to train its models. The thumbs up/down feedback button is one example of such a report. The same applies if you otherwise choose to allow Anthropic to use your data. A thumbs down in Claude for Work is therefore feedback sent to Anthropic that can be used for training.